Mei added a new skill to an HR onboarding plugin, and the upload came back with HTTP 409. She looked through what the API showed her and found no skill with the same name.

Create Plugin Version in the Claude Enterprise Plugins API returns this conflict in a specific case. The Plugin is in the organization's library marketplace, and the new version adds a skill whose name matches an organization skill that this API does not list. That explains why her search through the API turned up nothing.

The refusal carries `error_code` `skill_name_taken`, and `details.skill_name` holds the name that collided. Mei reads that field to see which skill is at fault, gives her new skill a different name, and uploads again to `POST /v1/organizations/plugins/{plugin_id}/versions`.